Direct connection is how a self-hosted Claude Managed Agents server reaches a Git host. Clones, fetches and pushes relayed for a session are Git traffic, and that traffic bypasses `HTTPS_PROXY`. Your network therefore has to allow the server to connect to each Git host that sessions use, such as `github.com` when it is listed in `git.allowed_hostnames`.